MCP Tunnels, the private beta feature that connects Claude to MCP servers in a private network, treats security as a responsibility shared between Anthropic and the customer. Anthropic's share has three parts. It ensures that only Anthropic can access tunnels. It validates the customer's CA (certificate authority) certificate before connecting to the customer's MCP Gateway, the component that routes requests to the MCP servers. It also ensures that Claude sends requests only to tunnels owned by the customer's organization.